A customer success manager reports that the Salesforce plugin installed fine in Claude Desktop and its skills are there, yet Claude has no tools for reaching CRM records. The help desk looks at the organization's configuration and finds the marketplace but no managed MCP server for Salesforce.

That missing entry explains the symptom: without it, users get the plugin's skills but not its Salesforce tools. An admin adds it in the Enterprise Admin Console or in the `managedMcpServers` key of managed configuration.

The admin's first instinct is a friendlier label such as "Company CRM", but the entry must be named exactly `salesforce`. The Salesforce plugin defines an MCP server under that name. Claude Desktop pairs the admin's entry with the plugin's server by name, then connects that server using the client ID from the entry.